The developer of a spreadsheet add-in picks models through the named constants that the Claude SDK ships, so that a typo gets caught early. When he tries to select Claude Opus 5.6, autocomplete offers nothing for it.

The constant for Claude Opus 5.6 comes with the latest version of the SDK, so updating the SDK to that version is the fix.

One check belongs with the update: whether the latest release is a new major version compared with the one installed. If it is, the add-in must also migrate to API version `2026-10-21`, and the developer should plan for that work alongside the model switch. The model ID for Claude Opus 5.6 on the Claude API is `claude-opus-5-6`.